**Sixty checks, five seconds apart (Python)**

Sixty requests with a 5-second pause give a self-hosted Claude Managed Agents server up to 5 minutes to copy a turn's outputs. The limit matters because a turn that changed no outputs sends no sync event. Each request fetches one event, and the loop ends when it's no longer the last tool result but `session.files_synced`, a preview event for which the Python SDK has no type. Here `client` points at your server:

```python
betas = ["managed-agents-2026-04-01", "self-hosted-files-2026-12-09"]
event_types: list = ["user.tool_result", "session.files_synced"]

for _ in range(60):
    events = client.beta.sessions.events.list(
        session_id, types=event_types, order="desc", limit=1, betas=betas
    )
    if events.data and events.data[0].type == "session.files_synced":
        print("Files synced")
        break
    time.sleep(5)
```